# Code review: a setup script meant to lower Claude Code costs on Amazon Bedrock

The submitted Bash script, for a team on the Bedrock Invoke API that wants to avoid Opus pricing:

```bash
export CLAUDE_CODE_USE_BEDROCK=1
export ANTHROPIC_DEFAULT_OPUS_MODEL='us.anthropic.claude-opus-4-8'
export ENABLE_PROMPT_CACHING_1H=1
```

**Line 2, side effect.** Setting `ANTHROPIC_DEFAULT_OPUS_MODEL` while `ANTHROPIC_DEFAULT_SONNET_MODEL` is absent counts as selecting a primary model, and background tasks such as session title generation follow that selection. Claude Code reasons that an account steering its own Opus may not have the built-in Sonnet model enabled.

**Line 2, removal isn't enough.** With no primary model pinned, usage is billed at the Opus rate, and Opus models have a higher per-token price than Sonnet models. Make Sonnet the primary model explicitly. One way is to set `ANTHROPIC_MODEL` to a full Sonnet model ID. The other, available on the Invoke API, is to set `ANTHROPIC_DEFAULT_SONNET_MODEL` with `ANTHROPIC_DEFAULT_OPUS_MODEL` left unset, and it works only while allowlist enforcement for the Default model is off.

**Missing line.** If background tasks should run on Haiku, add `ANTHROPIC_DEFAULT_HAIKU_MODEL` with a model ID available in the account.

**Line 3.** `ENABLE_PROMPT_CACHING_1H=1` requests a 1-hour prompt cache TTL (time to live) in place of the 5-minute default, and the longer TTL is billed at a higher rate. Keep it only if you want that lifetime. The related switch `DISABLE_PROMPT_CACHING=1` turns prompt caching off.

Suggested revision:

```bash
export CLAUDE_CODE_USE_BEDROCK=1
export ANTHROPIC_MODEL='us.anthropic.claude-sonnet-4-6'
export ANTHROPIC_DEFAULT_HAIKU_MODEL='us.anthropic.claude-haiku-4-5-20251001-v1:0'
```